"Allow all browser actions" was an option on Claude in Chrome permission cards that Claude Desktop v1.32352.0 (2026-08-17) removed, as one of its Cowork changes. In its place, users were told to allow each website individually. The removal concerned the permission cards only, and the switch in Settings stayed as it was.